`slack_channel_id` is the Slack channel that a row's usage originated from in the legacy per-user report `GET /v1/organizations/analytics/user_usage_report`, available on Claude Enterprise with a `read:analytics` API key. It is populated only when `slack_channel_id` is in `group_by[]`. The value is null for usage outside Slack, for some Claude Tag (Claude in Slack) usage that has no channel recorded, and for usage recorded before channel attribution was enabled.